From about two days to about 30 minutes: that was the reduction reported in September 2026 for a central-bank analysis that an investment firm carries out on a recurring basis. An agent workflow produced the saving, and the person who set it up, the firm's Chief Economist, kept responsibility for review and judgment. The account comes from Charlie Flanagan, Chief AI Officer at Balyasny Asset Management.